An `input_required` result, which a remote MCP server returns to ask the person for input through MCP elicitation, can carry more than one request. In a Claude chat conversation on specification version 2026-07-28, the server should include no more than four requests (forms or links) in a single result. With more than four, Claude can cancel the extra requests, or it can reject the result.